# Onboarding checklist: counting local Claude Code and Cowork work toward a project

Eligible Claude Enterprise organizations report spend by project, using the tags (cost codes and similar labels) set on each project. Chat in a project and the unified chat and Cowork experience in a project are reported by project, and the new version of projects (beta) is reported with limits. Work on your own computer needs setup.

- [ ] **Update.** Claude Code in the terminal or on desktop needs Claude Code 2.1.305 or later (2.1.318 for the new version of projects), or Claude Desktop 3.6556.1 or later. Cowork tasks on your computer need Claude Desktop 3.6556.1 or later, with one project picked for the task.
- [ ] **Confirm that you can open the project.** Local usage counts only toward a project you can open. Otherwise it appears as "Not in a project," or "No tag" when grouped by a tag.
- [ ] **Copy the project ID.** Open the project in Claude and take the text after `/project/` in the URL, stopping at any question mark.
- [ ] **Set the project for Claude Code.** Use `.claude/settings.json` for one repository, or `~/.claude/settings.json` for all of them:

```json
{ "attributionProject": "PROJECT_ID" }
```

- [ ] **Check the JSON.** One stray comma can break Claude Code on that computer.
- [ ] **Trust the folder.** A repository's setting takes effect only after you accept Claude Code's trust prompt.
- [ ] **Consider teammates.** When a shared settings file names a private project, share the project with everyone who uses the file. They will be able to see its contents, so a separate project used only for tracking spend is the alternative.